The facts behind any one decision at Omar's startup are scattered. The request came by email, the debate happened in chat, the deadline is on his calendar, the ticket is in the tracker, and the final memo sits in a document store. As general counsel, he opens five windows to answer one question.

The `/brief` skill from the Legal plugin in Claude Cowork reads across all of those places. Setting it up starts with two actions. First, Omar opens the Legal plugin and adds it, which brings the `/brief` skill with it. Second, he connects the tools the skill draws on: his inbox, calendar, task tracker, chat, and wherever his reviews and decisions are stored. With those connected, a single brief pulls from the same five places that Omar used to open one by one.